**Create Plugin Version (Claude API)**

Create Plugin Version adds a version to an existing organization-owned Plugin by uploading the new version's files. It is part of the Claude API's beta Organization endpoints. The uploaded version becomes the one served to members, with one exception: when the Plugin's served version has been pinned, the served version stays as it is.

```
POST /v1/organizations/plugins/{plugin_id}/versions
```